**All**, **Selected**, and **All except** are the three **Workspaces** options for a Claude API OpenTelemetry destination, the OTLP endpoint that receives spans. A destination gets the spans of whichever workspaces it covers. **All** means every workspace in the organization, counting the Default Workspace and any created later. **Selected** limits coverage to the workspaces you pick. **All except** behaves like **All** but leaves out the workspaces you pick.